**Q: My understanding is that Wix on Claude is pitched at both tiny one-page sites and whole businesses, with a fast launch. Correct?**

That matches the pitch. The Wix listing in the Claude marketplace puts it this way: "From a landing page to a full online business, Wix gets you online in minutes and helps you grow." Two claims sit in that sentence. One concerns range, which runs from a single landing page at the small end to a full online business at the large end. The other concerns speed, stated as getting online in minutes. Both are the listing's own claims about Wix, so attribute them to the listing when you repeat them.